**`client.beta.agents.create` with an MCP server (Python)**

`client.beta.agents.create` in the Python SDK creates a Claude Managed Agents (beta) agent and accepts Model Context Protocol (MCP) servers through `mcp_servers`. The call below declares a server named `github` for a `claude-opus-5-6` agent. Its `tools` list holds the built-in agent toolset and the `mcp_toolset` that matches the server. No token is passed here, since authentication is supplied at session creation.

```python
agent = client.beta.agents.create(
    name="GitHub Assistant",
    model="claude-opus-5-6",
    mcp_servers=[
        {
            "type": "url",
            "name": "github",
            "url": "https://api.githubcopilot.com/mcp/",
        },
    ],
    tools=[
        {"type": "agent_toolset_20260401"},
        {"type": "mcp_toolset", "mcp_server_name": "github"},
    ],
)
```